**Offering a connector without switching it on for everyone**

At a university library, only three cataloguers need the remote connector to the records system, yet it appears in the sessions of all forty staff. The administrator wants it available but opt-in.

Claude Desktop v4.29.0 (2026-10-27) added `defaultState` to remote entries of `managedMcpServers`, the managed key that lists MCP servers. She adds this member to the server's entry:

```json
"defaultState": "off"
```

The connector then stays out of each person's sessions until that person turns it on under Connectors in the + menu.

Because the connector is already in use, she tells the cataloguers beforehand. Adding `"off"` to a connector in use turns it off for everyone who has not switched it on, so they may need to enable it from that menu.